When an existing shopping or merchant agent needs one more flow, three pieces have to be put in place: the skill for that flow, the wiring for the tools it calls, and a first set of eval cases. The commerce-builder plugin for Claude Code, from Anthropic's anthropics/commerce-agents repository, handles all three for a single flow at a time through the command `/add-commerce-flow <flow>`.